**Q: I'm new to MCP and a bit confused. I've seen both -32002 and -32602 described as "resource not found". Are they equally official, or is one the real one?**

One is canonical: `-32602`. SEP-2164, a Model Context Protocol (MCP) proposal created on 2026-01-28, ends its migration path by saying the MCP specification should document `-32602` (JSON-RPC's Invalid Params) as the canonical error code for a resource that doesn't exist. You see `-32002` because the specification recommended it before that proposal, and because clients SHOULD keep recognizing it alongside `-32602` during the transition. SEP-2164 has Final status and stands as a record of the accepted design; the current MCP specification and its changelog hold the authoritative wording.